**Q: Which frontmatter fields does a Claude Code slash-command SKILL.md take?**

The example-command skill in the Claude Code example-plugin, part of Anthropic's anthropics/claude-plugins-official repository, lists five fields that skills in the `skills/<name>/SKILL.md` layout support. Frontmatter is the YAML block between `---` lines at the top of the file. The fields are:

- `name`: the skill identifier, matching the directory name
- `description`: a short description shown in /help
- `argument-hint`: hints for command arguments, shown to the user
- `allowed-tools`: tools pre-approved for the skill, which reduces permission prompts
- `model`: an override of the model, for example "haiku", "sonnet" or "opus"

The example-command file itself sets the first four and leaves `model` out.